Priyanka administers the containers her developers code in. One of them reports that a 500-file migration never has as many agents working at once in the container as on his laptop.

The migration is a Claude Code dynamic workflow, a script orchestrating many subagents. To bound local resource use, the workflow runtime runs at most 16 agents concurrently by default. The number drops when Claude Code has fewer CPUs available, and a CPU-limited container counts as such a case, which fits what the developer sees.

To change the limit, Priyanka sets `CLAUDE_CODE_WORKFLOW_MAX_CONCURRENT_AGENTS` to any value from 1 to 256. That range lets her raise the limit on a roomy machine or lower it on a busy one. She checks the installed version first, because the setting requires Claude Code v2.1.269 or later.